**Locating a cited passage in a document (Claude Messages API)**

To point a reader at the passage behind a citation, an application needs to know the document and the range within it. Every document citation from the Claude Messages API supplies `cited_text`, the number `document_index`, and the nullable strings `file_id` and `document_title`. The range fields reveal the citation type. A citation with `start_page_number` and `end_page_number` is a `page_location`. One with `start_block_index` and `end_block_index` is a `content_block_location`. When the range is given by `start_char_index` and `end_char_index`, the type is `char_location`.